**Finding a person's email, title and mailing location in Salesforce**

A person's name, email address, phone number, title and mailing location, together with a link to an account, are stored in `FirstName`, `LastName`, `Email`, `Phone`, `Title`, `MailingCity/State/Country` and `AccountId`, and `OwnerId` accompanies them. The claude-tag-plugins repository's salesforce-api skill, which documents the Salesforce REST API for the salesforce plugin, groups these as the common fields of the `Contact` sObject (an sObject being a Salesforce object type).